A regional sales manager for a furniture wholesaler wants a weekly coaching report. For each call it should pull the content analysis, the scorecards and the interactions. Her analyst guesses the third permission will have "interactions" in its name and cannot find it.

The name is different. The Zoom plugin, a partner-built Claude plugin in Anthropic's knowledge-work-plugins repository, has a granular scopes reference that maps Zoom API endpoints to OAuth scopes, the permission strings an app requests. In Zoom Revenue Accelerator, "Get conversation interactions" uses `zra:read:conversation_participants`. "Get conversation content analysis" uses `zra:read:conversation_analysis`, and "Get conversation scorecards" uses `zra:read:conversation_scorecards`. Each also comes in an `:admin` form. The report's unsuffixed set is:

```
zra:read:conversation_analysis
zra:read:conversation_scorecards
zra:read:conversation_participants
```

For the `:admin` versions, the analyst appends that suffix, as in `zra:read:conversation_participants:admin`.